**Q: When Claude calls an MCP tool in a chat, how does that look in the Compliance API export? Is the result a separate message?**

It can sit in the same message. In the example response for the Get chat messages endpoint of Anthropic's Compliance API, one assistant message's `content` holds a `tool_use` block, its `tool_result` block and the final `text` block. The first of these is:

```json
{
  "type": "tool_use",
  "id": "toolu_01Abc",
  "name": "search_tickets",
  "input": "{\"query\":\"dashboard\",\"status\":\"open\"}",
  "truncated": false,
  "integration_name": "Example Integration",
  "mcp_server_url": "https://mcp.example.com"
}
```

The result's `tool_use_id` is also `toolu_01Abc`, which pairs it with the call. The `input` is a JSON-encoded string that may be shortened, so check `truncated` before parsing it. `integration_name` and `mcp_server_url` name the integration and the MCP server that provide the tool, and either can be null.